A scheduled re-warm on the Claude API is a repeated prompt cache pre-warm: a `max_tokens: 0` request that runs prefill, writes the cache at the `cache_control` breakpoint and generates no output. Repeating it can be necessary because a warmed entry expires on the usual TTL (time to live). When real traffic has gaps longer than the TTL, send the pre-warm at least every 5 minutes for the default cache, or choose the 1-hour TTL with `ttl: "1h"` and re-warm less often. Real requests that arrive more often than every 5 minutes keep the cache warm on their own, so that traffic needs no interval re-warm.